**`TelemetryDestinations.Workspaces.List` (Anthropic Go SDK, beta)**

`client.Beta.Organization.TelemetryDestinations.Workspaces.List` lists the workspaces of one organization telemetry destination. This beta method of the Anthropic Go SDK takes a context, the destination's ID as a string, and a params struct of type `anthropic.BetaOrganizationTelemetryDestinationWorkspaceListParams`. It sends GET /v1/organizations/telemetry_destinations/{destination_id}/workspaces. The result is a pointer to a `pagination.PageCursor` of `anthropic.BetaTelemetryDestinationWorkspace` items, along with an error.

```go
client.Beta.Organization.TelemetryDestinations.Workspaces.List(
	ctx context.Context,
	destinationID string,
	params anthropic.BetaOrganizationTelemetryDestinationWorkspaceListParams,
) (*pagination.PageCursor[anthropic.BetaTelemetryDestinationWorkspace], error)
```